`inferenceFoundryBaseUrl`, the Claude Desktop on 3P (third-party) key for a gateway or proxy in front of Azure AI Foundry, is origin-pinned. When a bootstrap server, which delivers configuration values to the app, supplies this URL, it must share the origin of `bootstrapUrl`, or Claude Desktop drops it. Setting `bootstrapOidc` lifts the limit. The limit also does not apply to a value set in an MDM profile, in the local configuration file or in the Enterprise Admin Console.